**A Pro, Max, or Ultra user who doesn't see the new projects yet**

Some subscribers on Claude's Pro, Max, or Ultra plans may not yet have the redesigned projects, because the rollout happens in stages and the feature is in beta. The option for someone still without access is to join the waitlist. What they are waiting for is the new version of Claude projects, which on those plans covers three surfaces: chat, Cowork, and Claude Code.